Routes under `/v1/skills` on Claude Platform on AWS are divided among five IAM actions. Adding a skill with `POST /v1/skills` takes `CreateSkill`, enumerating skills with `GET /v1/skills` takes `ListSkills`, removing one with `DELETE /v1/skills/{id}` takes `DeleteSkill`, and version writes take `UpdateSkill`. One action handles all reads of a single skill: `GET /v1/skills/{id}` plus its `/versions`, `/versions/{version}` and `/versions/{version}/content` routes. Since that includes the content, principals with read-only access can download a skill's bytes. That action is `GetSkill`.